**Migration guide: replacing a session polling loop with Managed Agents webhooks (Python)**

An application that polls Claude Managed Agents sessions to refresh a chat interface can let four webhook types drive the refresh. The Python fragment below runs inside an HTTPS handler; `show_working`, `show_retrying`, `review_idle` and `close_chat` are your own functions.

```python
event = client.beta.webhooks.unwrap(raw_body, headers=headers)
data = event.data
match data.type:
    case "session.status_run_started":
        show_working(data.session_id)
    case "session.status_rescheduled":
        show_retrying(data.session_id)
    case "session.status_idled":
        review_idle(data.session_id)
    case "session.status_terminated":
        close_chat(client.beta.sessions.retrieve(data.session_id))
```

**Make `show_working` repeatable.** A session emits `session.status_run_started` whenever it moves to `running`, so one-time setup does not belong there.

**Leave retries alone.** After `session.status_rescheduled`, the session is recovering from a transient error on its own.

**Check before reopening the input box.** An idle agent may be awaiting the next message, a tool approval or a custom tool result, or it may be paused at its session budget. `review_idle` should list the session's events, find the most recent `session.status_idle` event and read its `stop_reason`, a field found in neither the webhook payload nor the session object. A value of `budget_reached` means new `user.message` events return a 400 until the budget is changed or removed, so keep the box disabled.

**Word the closing notice neutrally.** Completed sessions and errored sessions both send `session.status_terminated`. In a multiagent session, it also marks the end of the primary thread.

**Keep a slow reconciliation pass.** With async tools, `session.status_idled` might not fire for a call that waits on you. Events can also arrive out of order, and one is dropped after three failed delivery attempts, so the fetched session should decide what the interface finally shows.